# Decision guide: models, speed and context by where Claude runs

Claude Code 2.1.352 (December 17, 2026) changed model-related behavior differently for each environment. Find yours below.

**You connect through a Claude apps gateway.** The default models were updated. If the new defaults suit you, there is nothing to set. To remain on an older Opus, set `ANTHROPIC_DEFAULT_OPUS_MODEL`; for an older Sonnet, set `ANTHROPIC_DEFAULT_SONNET_MODEL`. To see what is available, open `/model`, which began showing the Opus, Sonnet and Haiku versions that the gateway offers.

**You use Claude Models on Google Cloud (Anthropic managed) and want fast mode.** The `/fast` command became available there for Opus 5.5 and the newest Fable. Claude Desktop was the exception and did not get it. When fast mode is refused, it falls back to standard speed.

**You use the Claude tab in Claude Desktop on a third-party provider.** Auto-compact, the automatic compaction of a long conversation, moved to a 500K window on Sonnet 5.5 and Haiku 5.5. The earlier window was 1M. An admin who wants another size sets `autoCompactWindow`.

**You run scheduled tasks in Claude Code on the web.** When your organization turns off a task's model, the choice of substitute changed. Taking a Sonnet task as the example, it started usually running on the newest Sonnet still allowed, and no longer switching to Opus.